A senior partner preparing an annual review would rather not have anything new created in his firm's analytics system today. He wonders whether saying no will stall the work or bring repeated requests.

The `/pre-meeting` skill in Anthropic's Claude for Financial Advisors plugin tells Claude to ask about saving a portfolio to the analytics platform (its source 8) once per conversation, plainly, before the first save, and in the same message as any data question still open. Without agreement, the prep document is written without the analytics. Claude is then told to say this line verbatim in the close: "[platform]'s risk and stress-test analytics aren't in this prep: they run only on a saved portfolio, and nothing was saved there without your OK." It adds no invitation to reconsider and offers nothing that reads a saved portfolio.